On his laptop, a freelance automation consultant named Wei tries one of the helper scripts that came with an AI agent's add-on. The service refuses every request. He considers pasting a real key into the file and pushing it to version control.

The scripts bundled in the GitHub repository anthropics/claude-tag-plugins, a set of plugins for @claude (Claude Tag), send this header:

```
Authorization: Bearer ${TOKEN}
```

They are meant for a runtime that injects credentials into outbound requests. When they run outside that runtime, for example in local development or in CI without secrets configured, the token variable is unset or holds a placeholder, and requests are rejected with `401`. That explains what Wei sees. His planned fix is ruled out: the repository's README says never to commit real credentials and to configure them through the runtime's secret injection mechanism.